**Briefing: the sql-queries skill in Anthropic's Data Analyst plugin**

*Where it lives.* Anthropic's GitHub repository anthropics/knowledge-work-plugins includes a Data Analyst plugin, and one of that plugin's files is data/skills/sql-queries/SKILL.md. The file defines the sql-queries skill, whose frontmatter carries the setting `user-invocable: false`.

*What it is for.* The skill guides Claude toward SQL that is correct, performant and readable on the major data warehouse dialects, with Snowflake, BigQuery, Databricks and PostgreSQL named in its description. That description lists four occasions for using it: writing queries, optimizing slow SQL, translating between dialects, and building complex analytical queries with CTEs (common table expressions), window functions or aggregations.

*What it contains.* A dialect reference gives date/time syntax, string functions and performance tips for each of several systems. Among them are PostgreSQL, Snowflake, BigQuery and Amazon Redshift. The PostgreSQL entry also covers Aurora, RDS, Supabase and Neon.

*A sample of the differences.* Even asking for the current date or time takes different names and punctuation, as the skill lists them:

```sql
-- PostgreSQL
CURRENT_DATE, CURRENT_TIMESTAMP, NOW()
-- Snowflake
CURRENT_DATE(), CURRENT_TIMESTAMP(), SYSDATE()
-- BigQuery
CURRENT_DATE(), CURRENT_TIMESTAMP()
-- Redshift
CURRENT_DATE, GETDATE(), SYSDATE
```

`CURRENT_DATE` appears without parentheses for PostgreSQL and Redshift and with them for Snowflake and BigQuery. Snowflake's entry shows `SYSDATE()` while Redshift's shows a bare `SYSDATE`. Of these four lists, only PostgreSQL's has `NOW()` and only Redshift's has `GETDATE()`.